Members of a gym can change their plan while the site's Zoom assistant is already loaded, and the developer maintaining the member portal wants the details about the visitor to be brought up to date when that happens. She asks whether there is a call for it and whether every integration has to make it.

For Zoom Virtual Agent on the web, the method is:

```text
updateUserContext()
```

It refreshes user variables. The virtual-agent skill in the Zoom plugin, a partner-built Claude plugin for planning, building and debugging Zoom integrations, places it at step five of the web lifecycle, after the control calls `open`, `close`, `show`, `hide` and `endChat`, and before removing listeners during page teardown. The skill marks the step as optional, so an integration may leave it out. Her portal, where visitor details change, is a case for including it.